**What replaces `any` in an MCP server written in TypeScript**

A developer tempted to type a value as `any` should choose `unknown` or a proper type, and each async function should declare its `Promise<T>` return type explicitly. These two rules are TypeScript quality items that a Model Context Protocol (MCP) server should meet before it is finalized. They come from the checklist in the Node/TypeScript MCP Server Implementation Guide, part of Anthropic's mcp-builder skill, which covers v1 of the TypeScript SDK (`@modelcontextprotocol/sdk`) and sends new servers to the v2 guide.